Diego just shipped a new endpoint and wants the Claude conversation that handles his payments work to know about it, without switching over and retyping the news.

Projects in Claude Code, a public beta where each project is one conversation coordinating related tasks, can message each other. In the project conversation, Diego says what to send and names the project it goes to:

* "Tell my Payments API project that the v2 endpoint is live"
* "Ask my Docs site project which pages still mention the old endpoint"

The first time he messages a project, Claude shows the message and asks before sending. If Claude in the other project replies, the reply appears in the conversation Diego sent the message from. The feature is available on Pro, Max, and Ultra plans; on Team and Enterprise plans, an Owner must first turn on **Messages between projects**.